# Conversation History as a Ledger: Thinking Blocks in the Claude API

An accountant's ledger grows only at the bottom, and earlier lines stay as they were written. A conversation sent to current Claude models through the Claude API should be kept the same way. This discipline is called append-only history. When the API returns an assistant turn, the application adds that turn to the history exactly as received. The turn may contain thinking blocks, the parts that carry Claude's thinking, and these go back to the API unchanged with the rest of the turn.

The stakes are clearest on the Claude models that have preserved thinking. On those models, a change to something earlier in the conversation invalidates every thinking block that follows it, and the request can get a 400 error. Four changes have this effect:

1. Editing a message that was already sent.
2. Rebuilding the system prompt.
3. Rebuilding the tools.
4. Summarizing earlier turns in place, so that a summary stands where the original turns were.

Consider a conversation of twenty turns in which the application rewords the message at turn five. Each thinking block produced after turn five is now invalid, which puts the next request at risk of the error. Collapsing turns one to ten into a short recap does the same to the thinking blocks that come later.

Applications still need to adjust instructions and cope with long conversations, and two mechanisms serve as the recommended alternatives to rewriting. A mid-conversation system message delivers new instructions partway through while the original system prompt stays intact. Server-side context management is the other option, used instead of having the client rewrite old turns.